Three Bedrock service tiers can be chosen from Claude Code as of version 2.1.122: `priority`, `flex` and `default`. The selection travels in a header named `X-Amzn-Bedrock-Service-Tier`. To make the choice, a user sets the environment variable introduced in that release, `ANTHROPIC_BEDROCK_SERVICE_TIER`, as in this line for the `priority` tier:

```bash
ANTHROPIC_BEDROCK_SERVICE_TIER=priority
```